The lone developer of a houseplant-care tracker already tried new-user sign-up on a private link and now wants to see what a stranger would see. Anthropic has turned on sign-up from your connector, part of the Signing in with Claude beta, in which Claude offers a **Continue with Claude** dialog box to people adding a connector. The next check runs from the public listing.

She needs a Claude account on a Free, Pro, Max, or Ultra plan that has neither the connector nor an account in the tracker, plus a browser that isn't logged in to the tracker. She adds the connector from the listing, clicks **Continue with Claude**, and completes the connection. The pages should match those seen on the connector's test page. For another new-user run, she removes the connector from Claude, deletes the test account in the tracker, and logs out.